A Claude for Outlook sign-in that stalls after "Connect", with the browser page listing eligible plans and an upgrade link while the Claude pane goes on displaying the sign-in code until it expires, is what happens with a Free Claude account. Installing the add-in succeeds on that account, but completing sign-in does not. The add-in is offered on Pro, Max, Team, and Enterprise plans and is not available on the Free plan.